**Q: If I load most of a big codebase into Claude Opus 5, will it start ignoring my instructions or fumbling tool calls as the context fills up? How much fits, anyway?**

Claude Opus 5 has a 1M token context window. The context window is the amount of material the model can work with at one time, and on this model 1M tokens is both the default size and the maximum. There is no smaller default to raise and no larger size beyond it.

Regarding degradation, Claude Opus 5's instruction following, tool calling and reasoning stay consistent throughout the window. A long session with a large codebase loaded should therefore behave consistently on those three fronts, provided that everything fits within the 1M token limit.